`case result.type` is the branching statement in a Ruby handler for Claude API Message Batch results, where `result` is `entry.result`. Each branch reads a different part of the object. The `:succeeded` branch uses `result.message`. The `:errored` branch uses `result.error.error.type`, in which `error` appears twice. The `else` branch catches `:canceled` and `:expired`.

```ruby
result = entry.result
case result.type
when :succeeded
  puts result.message.stop_reason
when :errored
  puts result.error.error.type
else # :canceled or :expired
  puts result.type
end
```

The types are Symbols, so the `when` clauses must use Symbols too.